**Status-only refusals from the revocation endpoint**

Status-only refusals from the Claude Platform OAuth (beta) revocation endpoint have a body that might not be JSON. When it is JSON, `error` is an object, not a string.

| Status | Cause | Action |
| --- | --- | --- |
| `400` | A parameter exceeds its length limit | Correct the request. Don't retry. |
| `429` | Too many failed requests from your IP address | Retry with backoff. |
| `500` | `auth.claude.com` failed to process the request | Retry with backoff. Contact support if it persists. |
| `501` | Anthropic turned the endpoint off | Don't retry. Contact support. |